**When Claude fetches a web page, does the result come back as a plain string? I also want to know when it was retrieved.**

It isn't a bare string. In the Claude Messages API, the `content` of a `web_fetch_tool_result` block is either a `web_fetch_result` or a `web_fetch_tool_result_error`. A `web_fetch_result` wraps the fetched material in a `document` block, gives the fetched `url`, and may include `retrieved_at`, an ISO 8601 timestamp. That timestamp is optional, so handle a missing or null value.

```json
{
  "type": "web_fetch_result",
  "url": "https://example.com",
  "retrieved_at": "2026-01-15T10:30:00Z",
  "content": {
    "type": "document",
    "source": {"type": "text", "media_type": "text/plain", "data": "Page text"}
  }
}
```